A finished task doesn't end the Claude Code process behind it. On a Linux or macOS remote machine used for a Claude Desktop SSH session, that process stays alive once the work is complete. An administrator who wants it ended asks the user to act at a time when Desktop has a connection to that machine. The action to take is to archive the session.